Batched requests that involve a tool definition or a structured data model have a restriction in the Claude Ruby SDK: the class can't be handed over directly. A Message Batch request's `params` accept neither `BaseTool` nor `BaseModel` classes, so the definition has to be written as a hash. The schema for that hash can come from the existing class, through the method `.to_json_schema`.

```ruby
lookup_schema = OrderLookup.to_json_schema
```

In this line, `OrderLookup` is a placeholder for one of the application's own classes.